**Q: Is there data on how much Claude Code gets used to automate tasks compared with the Claude.ai chat app?**

There is. Anthropic's research on software development impact, as cited in Kashyap Coimbatore Murali's Claude Code ROI guide, found that 79% of Claude Code conversations were automation tasks, versus 49% on Claude.ai. The guide cites two further figures from that research. Feedback loop interactions, meaning iterative development and debugging, made up 35.8%. Directive conversations, meaning direct task completion, made up 43.8%. The research is published at https://www.anthropic.com/research/impact-software-development.